**I put `sshHostAllowlist` in `managed-settings.json`, and Claude Desktop acts as if it isn't there. The machine also gets a Claude Code MDM policy. Don't the two get merged?**

For the SSH keys, not by default. When a computer has both a Claude Code mobile device management (MDM) policy and a managed settings file, and any policy key is set in the MDM policy, Claude Desktop by default ignores the SSH settings keys in the file. That covers `sshConfigs`, `sshHostAllowlist` and `disableDesktopLocalSessions`.

Set those keys in the MDM policy: the `com.anthropic.claudecode` managed preferences domain on macOS, or the `HKLM\SOFTWARE\Policies\ClaudeCode` registry key on Windows. This guidance is for users who sign in to Desktop with a Claude account.